Claude Opus 5.6, Claude Opus 5.5, Claude Sonnet 5.6, Claude Sonnet 5.5, Claude Fable 5.2, Claude Fable 5.1, Claude Mythos 5.2 and Claude Mythos 5.1 do not accept forced tool use, the Claude API mode in which `tool_choice` type `any` or `tool` requires a tool call. They return a 400 error for both types regardless of thinking settings, so no thinking configuration provides a workaround. Requests to these eight models need an alternative to forced tool use, which starts with leaving `tool_choice` at `auto`. Every other model, Claude Opus 5 among them, accepts forced tool use.